Hand-planned routes, long stretches of admin at the end of a day in the field, and missed follow-ups make up what one vendor in the Claude marketplace calls "the old way of field sales." That vendor is Badger Maps, and in its Badger Maps (Standard) listing it asserts that all three problems are removed by Badger AI, the set of opt-in AI features it has added to its field sales platform.